A no-code automation builder lets users create their own actions while chatting with Claude. A user says "make me a step that posts to our shift calendar," and the action has to be callable on the very next turn, though it didn't exist when the chat began.

On September 22, 2026, the Claude API gained a beta for this, enabled by the `inline-tools-2026-09-15` header. The app sends a mid-conversation system message containing a `tool_addition` block, and that block holds the tool's complete definition:

```
tool: {"type": "tool_definition", "definition": {...}}
```

The `tools` parameter stays as it was, and the prompt cache is not invalidated. If the user connects an MCP server instead of building a single action, the definition can be an MCP toolset. That case needs the MCP connector's `mcp-client-2026-09-15` beta header in addition to `inline-tools-2026-09-15`.